**Three prefill jobs that structured outputs can take over**

Structured outputs is a Claude Platform feature designed specifically to make Claude's responses follow a given schema. It can replace prefill, a partial assistant message that Claude continues, in three situations: forcing a format such as JSON or YAML, classifying input into valid labels, and keeping introductory text out of the response. This matters on Claude 4.6 and later models and Claude Mythos Preview, where the Claude API returns a 400 error if the last assistant turn is prefilled.